**Q: Interview findings are qualitative. I take it the Design plugin's `/research-synthesis` can check them against usage numbers, but only when an analytics tool is connected?**

Yes, that matches how the skill is written. Anthropic's research-synthesis skill, in the anthropics/knowledge-work-plugins repository, has a conditional block for a product analytics connector, which it marks with the placeholder `~~product analytics`. If that connector is connected, the skill gives Claude two tasks. One is to "Validate qualitative findings with usage data and behavioral metrics". The other is to "Quantify the impact of identified pain points". In practice this means a problem that participants described in interviews can be checked against usage data and given a measure of its impact.